A travel planner built by Olu asks Claude to compare three cities. Claude's single response contains three calls to his weather function, and Olu's code works through them one after another, so the traveler waits for the sum of all three lookups.

Parallel tool use in the Messages API fits this case. When one response from Claude holds several tool calls, parallel tool use lets the developer run those calls at the same time. Olu would start all three weather lookups together and return the results to Claude. The technique is taught in the Claude Academy course "Tool use with the Messages API", which assumes that the basic round trip of call, run, and return already works in the learner's code.